**Comparing the tool families in the Bitly plugin for Claude**

The tools named in the Claude marketplace listing for the Bitly plugin can be sorted by subject into four families. A tool here is a named operation that the plugin makes available in Claude.

| Family | Count | Tool names |
|---|---|---|
| Short links | 6 | `create_short_link`, `get_short_link_details`, `update_short_link`, `delete_short_link`, `expand`, `custom_backhalf` |
| Link analytics | 7 | `link_metrics`, `link_clicks_summary`, `link_countries`, `link_cities`, `link_devices`, `link_referrers`, `link_referring_domains` |
| QR Codes | 5 | `create_qr_code`, `get_qr_code`, `get_qr_code_image`, `update_qr_code`, `get_group_qr_codes` |
| Users, organizations and groups | 6 | `get_user`, `get_organizations`, `get_groups`, `get_group_details`, `get_group_short_links`, `get_group_short_links_sorted` |

Several differences show up in the names. Link analytics is the largest family, and all seven of its names begin with `link_`. Every name in the user, organization and group family begins with `get_`.

Short links and QR Codes make a closer pair. Each has a creation tool (`create_short_link` and `create_qr_code`) and an update tool (`update_short_link` and `update_qr_code`). Only short links have a named deletion tool, `delete_short_link`. The QR Code family has an entry with "image" in its name, `get_qr_code_image`, alongside `get_qr_code`.

Groups appear in two families. The tool `get_group_qr_codes` pairs a group with QR Codes, while `get_group_short_links` and `get_group_short_links_sorted` pair a group with short links.